Switching Claude's reasoning on or off in the Messages API depends on the model being called. A model that thinks only when asked needs this in the request:

```json
{"thinking": {"type": "adaptive"}}
```

Turning reasoning off uses `thinking: {"type": "disabled"}`, a value that works only on models that accept it. Apart from the cases where it is off by default, the Messages API starts with the feature enabled. That feature is adaptive thinking, Claude's per-request decision about whether and how long to think.